**Sent a 400-line build log as a late result and the input token count ran higher than the log alone explains. Why?**

The Claude API adds text of its own. With async tools on the Messages API, you first answer a slow call with a `tool_result` whose `status` is `"running"`, then send a late result for the same call when output is ready. The API adds short text to both kinds of result, and that text counts toward input tokens.

Late results have a per-line cost as well: one or two extra tokens for each line of your output. For a 400-line log, that comes to 400 to 800 tokens on top of the log itself. You don't write this added text, and there's nothing in it for your code to parse.